**Supporting longer sessions on a self-hosted Managed Agents server**

To let sessions run longer on a self-hosted Claude Managed Agents server, give the server's container a higher memory limit. The event read limit, which is the most bytes of a thread's events loaded into memory, grows with it by default. A 2 GiB read limit comes from 10 GiB of container memory, and a 1 GiB read limit comes from 6 GiB. Increasing the read limit directly without adding memory risks exhausting the server's memory, so avoid raising `limits.max_event_read_bytes` by itself.